**I asked Haiku first, so why does it print Sonnet?**

*Beginner, worried about a bug:* My Python script loops over `["claude-haiku-5-5", "claude-sonnet-5-5"]`, breaks when `response.stop_reason != "refusal"`, and finishes with `print(response.model, response.stop_reason)`. I got this:

```text
claude-sonnet-5-5 end_turn
```

Did it skip the first model?

*Answer:* Nothing was skipped. That line is what the refusal retry prints when the first model declines and the second one answers. Claude Haiku 5.5 received the request and returned `stop_reason: "refusal"`, so the loop continued. Claude Sonnet 5.5 then answered, and its `stop_reason` of `end_turn` is not a refusal, so the loop ended there. The print statement shows only the final response, which is why the second model's name appears. Store that name and use it for later turns.